If a Claude API request began at 10:00, the call that refreshes its cached prefix should leave by 10:04, however long the response took to complete. With the user still silent, further refreshes follow at 4-minute spacing, 10:08, 10:12 and onward, ending when a new turn comes in or the session is over. These are keep-alive requests (`max_tokens: 0` replays of the previous call), and the timing is anchored to the request's start because the prompt cache's 5-minute lifetime runs from that point.